Sofia tests her chess tutoring app on Windows with a friend. She calls the method that starts video and expects her friend's face to appear, but the only effect is that her own camera turns on.

That is the behavior that the Zoom plugin's guide in anthropics/knowledge-work-plugins describes among its critical timing rules. In the Zoom Video SDK for Windows, helpers, the singletons reached from the root SDK object, control only your own streams. `startVideo()` and `stopVideo()` on the video helper start and stop your camera, not anyone else's. To see another user's video, you subscribe via that user's Canvas (SDK-rendered) or Pipe (raw frames).

```cpp
sdk->getVideoHelper()->startVideo();  // Starts YOUR camera
sdk->getVideoHelper()->stopVideo();   // Stops YOUR camera

IZoomVideoSDKUser* remoteUser = ...;
remoteUser->GetVideoCanvas()->subscribeWithView(hwnd, ...);
```

Sofia gets her friend's user object and subscribes to its canvas with her window handle.